Wanting to be helpful, an office automation specialist named Greta listed every PDF library she knew in her agent's instructions: "You can use pypdf, pdfplumber, PyMuPDF, or pdf2image..." The agent was left to choose among four equals on each run.

When several tools could do the job, an Agent Skill should pick one default and mention alternatives only briefly. Greta replaces the menu in her skill's `SKILL.md` file with a clear choice and an escape hatch:

````markdown
Use pdfplumber for text extraction:

```python
import pdfplumber
```

For scanned PDFs requiring OCR, use pdf2image with pytesseract instead.
````

The agent now starts with pdfplumber and switches to pdf2image with pytesseract only for scanned documents that need OCR, the recognition of text in images.